# Decision Guide: Which Zoom Component View Method or Event to Use

An app embedding a meeting through Zoom Meeting SDK Web Component View (`ZoomMtgEmbedded`) acts with methods and observes with events. This guide follows the Component View skill in the partner-built Zoom plugin of anthropics/knowledge-work-plugins.

**To handle audio,** call `await client.mute(true)` or `await client.mute(false)` for the current user. The host alone can use `client.muteAudio(userId, true)` on one person or `client.muteAllAudio(true)` on all. Listen to `active-speaker` for the current speaker and `audio-statistic-data-change` for audio stats.

**For video,** await `client.startVideo()` or `client.stopVideo()`. Muting or unmuting a user's video with `await client.muteVideo(userId, true)` is host only. The related events are `video-active-change` and `video-statistic-data-change`.

**When a background is wanted,** `await client.isSupportVirtualBackground()` tests support, `await client.setVirtualBackground(imageUrl)` applies an image, and `await client.removeVirtualBackground()` takes it away.

**Screen sharing** begins with `await client.startShareScreen()` and ends with `await client.stopShareScreen()`. Share status arrives in `active-share-change` and share stats in `share-statistic-data-change`.

**Recording to the cloud** uses `await client.startCloudRecording()` and `await client.stopCloudRecording()`, and `recording-change` reports recording status.

**A name change** is made with `await client.rename(userId, 'New Name')`.

**To follow chat or devices,** subscribe to `chat-on-message` for messages, and to `media-sdk-change` or `device-change` for media device events. The skill's `device-change` example uses a callback with no payload argument.